**`clear_at_least` in conversations with async tools**

`clear_at_least` makes tool result clearing work in larger batches, and it is the recommended setting when context editing meets async tools on the Claude Messages API. The reason is that `clear_tool_uses_20250919` never removes an async call or any of its results, even once the call has ended. Those retained results can hold the prompt above an `input_tokens` trigger, which is the default trigger. Every new ordinary result can then cause an older one to be cleared, and each clearing invalidates the prompt cache. An async call is one that your application first answered with `status: "running"`.